The `output_format` argument of `client.messages.parse()` in the Anthropic Python SDK accepts a Pydantic model that nests other `BaseModel` classes, either as fields or as list items. It defines the JSON schema for Claude structured outputs. Below, `APIResponse` would be passed as `output_format=APIResponse`; `Payload` and `Metadata` are fields, and `APIError` is a list item type.

```python
from pydantic import BaseModel


class Payload(BaseModel):
    message: str


class APIError(BaseModel):
    code: str
    detail: str


class Metadata(BaseModel):
    request_id: str


class APIResponse(BaseModel):
    status: str
    data: Payload
    errors: list[APIError] | None = None
    metadata: Metadata
```